# Questions and answers: shell and repository work in self-hosted Claude Managed Agents

**The agent's `bash` command was rejected, and nobody was asked to approve it. Why?**

Look for characters that you can't see. Some invisible and control characters are able to hide text in a command, so under the `always_ask` permission policy the server denies the call without prompting. Likely sources are Windows line endings and pasted non-breaking spaces. Have the agent express those characters as escape sequences.

**The sandbox doesn't contain the repository. Where do I start?**

Search the session's events for `session.error`. A failed clone produces one, and the cause that it names is what you fix. With no error present, consider whether you use a sandbox image of your own. Such an image needs to run the cloning script, `cma-with-repositories`, before it runs the worker, the process that executes tools like `bash`.

**A turn ended with `tool_use_limit_reached_error`, and the message opens with `This turn stopped because 5 model responses`. What happened?**

The replies ran out of room during a tool call. Send a `user.message` to continue, and split the request into smaller pieces of work.

**Can my client send that message on its own?**

It can, but set a session budget when it does. Without a budget, an automatically continued session has no upper bound on its spending.